# How to check your Claude usage in Settings > Usage

These steps apply to the Claude apps on the Pro, Max, Ultra, Team and seat-based Enterprise plans.

1. Open **Settings > Usage**, found at claude.ai/settings/usage. The page displays progress bars for two kinds of limit: the five-hour session limit and the weekly usage limits.
2. Find **Plan usage limits**, the block at the top of the page. It shows progress towards both the session limit and the weekly limits.
3. Read **Current session** to learn how much of the plan's five-hour session limit you have used so far and how much time remains in the session.
4. Read **Weekly limits** to learn when the plan's weekly limit resets. This entry covers all models, and it also covers Fable if your plan includes it.

Verified accounts on the Ultra plan are an exception, because they won't see a five-hour session limit.

Usage credits can be enabled on the same set of plans: Pro, Max, Ultra, Team and seat-based Enterprise. On these plans the usage settings page also shows how much of the plan's limit has been used. The instructions for enabling credits depend on the plan. The Claude Help Center has one article titled "Manage usage credits for paid Claude plans" and another titled "Manage usage credits for Team and seat-based Enterprise plans."

An organization on a usage-based Enterprise plan uses the page for a different purpose. That plan has no specific usage limits, and the organization is charged based on consumption instead. Settings > Usage is where that consumption can be tracked.